**Fast mode fallback and cached prefixes**

Fast mode, the paid Claude API option selected with the `speed` field, needs a plan for 429 (rate limit) responses. One way to handle a 429 is to fall back to standard speed. Whether that fallback reads the existing prompt cache depends on whether fast and standard speed share cached prefixes. If they don't, the fallback request is slower to write and also starts with a cold cache. Read the Fast Mode documentation for how the feature is rate-limited and whether prefixes are shared, then design the 429 handling around those answers.